**The Stage 3 memory system in Anthropic's Agent SDK workshop**

The memory system in Stage 3 of Anthropic's Agent SDK workshop, which uses the Claude Agent SDK for Python, is built from two parts. The first is a tool, a capability the model chooses to call, and it lets the model decide what to save. The second is a hook, a callback the SDK fires automatically, and it injects the saved memories into every new conversation.